**I don't use npm scripts at all, just a single `server.js`. Do I have to fake a package script for the Claude Desktop preview?**

No. In `.claude/launch.json`, the preview server configuration for the Claude Desktop Code tab, the `program` field names a standalone script that runs directly with `node`. Writing `"program": "server.js"` results in `node server.js`. Extra flags go in `args`, an array that is only used when `program` is set:

```json
{
  "version": "0.0.1",
  "configurations": [
    {
      "name": "server",
      "program": "server.js",
      "args": ["--verbose"],
      "port": 4000
    }
  ]
}
```

Choose `program` for a Node.js script like yours. The `runtimeExecutable` and `runtimeArgs` fields are meant for the other case, starting a dev server through a package manager.